To draw a daily spend chart, a developer at an online retailer calls for Claude costs thirty times, once per day of the month. The `time_bucket_width` parameter on the Claude API's Get Cost By Dimension endpoint replaces that loop. It accepts `1d`, `1h` or `1m` and returns one row per bucket and dimension combination with usage. Each row's `starting_at` and `ending_at` are that bucket's bounds. Setting it makes `ending_at` required, and the time bucket counts toward `limit`, so he should raise the default of 20 or paginate.

```http
GET /v1/organizations/analytics/cost?starting_at=2026-09-01T00:00:00Z&ending_at=2026-10-01T00:00:00Z&time_bucket_width=1d&limit=100
anthropic-beta: analytics-usage-cost-2026-08-24
```

The endpoint is in beta and takes an Admin API key or an API key with the `read:analytics` scope. Organizations with HIPAA readiness enabled receive a 400 error.